Hana likes a desktop pop-up when long work finishes, so she can leave the terminal in the background. The pop-up appears when she uses Claude Code interactively, yet her TypeScript Agent SDK app returning the same value stays silent.

That difference is by design. The `terminalSequence` field of a hook's `SyncHookJSONOutput` holds a terminal escape sequence, such as an OSC 9 or OSC 777 desktop notification, for Claude Code to emit on the hook's behalf. Only the interactive CLI emits it, and the Agent SDK ignores the field.

```typescript
return { terminalSequence: "\u001b]9;Render finished\u0007" };
```

The contents are restricted as well. Claude Code permits only the notification and title OSCs (0, 1, 2, 9, 99 and 777) and BEL. If Hana adds anything else, a color code for instance, the whole value is ignored, including the permitted part.